**Will I need to write my own SSE parser to stream from the Claude API in Python, and then a second one for my async code?**

No parser is needed in either case. The Anthropic Python SDK supports streaming over Server-Sent Events (SSE) and hands you the events directly. Add `stream=True` to `messages.create`, then iterate over the result:

```python
from anthropic import Anthropic

client = Anthropic()
stream = client.messages.create(
    max_tokens=1024,
    messages=[{"role": "user", "content": "Tell me a short joke."}],
    model="claude-opus-5-6",
    stream=True,
)
for event in stream:
    print(event.type)
```

The asynchronous client, `AsyncAnthropic`, has the same interface. Await the call with `stream = await client.messages.create(..., stream=True)` and loop with `async for event in stream`, printing `event.type` the same way.